The admin screen of a grant-writing assistant has a "set spending limit" button that should work on any run in progress. Most runs were started with no limit, and the developer plans to attach one only when a manager clicks.

That plan fails on Claude Managed Agents (beta, header `anthropic-beta: managed-agents-2026-04-01`). A session's `budget`, the hard dollar cap on its list-priced spend, is create-only. A later session update can change it or remove it, but an update can never add one.

The workable design sends a generous budget with every CreateSession request:

```json
"budget": {
  "type": "limit",
  "max_list_cost": { "amount": "10000", "currency": "USD" }
}
```

The amount is in cents, so this cap is $100.00. The button can then change the figure through `client.beta.sessions.update` in Python or TypeScript. Removing the budget deserves a warning in the interface, since it cannot be added back to that session.